Every Friday, Darnell logs in to his agency's build servers and clears Claude Code sessions that hung on all week, even though he set a limit that frees quiet ones.

Darnell runs a Claude Code self-hosted environment (public beta on Team and Enterprise plans), where runner processes on his servers host cloud sessions. His limit, `--release-idle-session-min`, releases only sessions that count as idle. A session that doesn't, for example one whose turn ended while a background task keeps running, holds its slot past that limit. The remedy is to add `--kill-session-after-min`, a backstop set above the longest expected session:

```bash
claude self-hosted-runner \
  --environment-secret-file /etc/claude/environment-secret \
  --base-dir '<writable-dir>' \
  --release-idle-session-min 30 \
  --kill-session-after-min 480
```

He replaces `<writable-dir>` with his own directory. A released session resumes from a fresh clone, without any work it hadn't pushed.